# Troubleshooting: an off-topic article appears among the retrieved sources

**Applies to:** the Python chatbot in the Claude Cookbook tutorial "How to build a RAG system using Claude and MongoDB" (March 6, 2024). It is a naive retrieval-augmented generation (RAG) system that passes MongoDB vector search results to `claude-opus-5-5` as context.

**Symptom.** You ask about one subject, and one of the listed sources is only loosely connected to it.

**Is this a bug?** The tutorial's own sample run shows the same thing. For the query "Give me the best tech stock to invest in and tell me why", the results included "3 Millionaire-Maker Hydrogen Stocks to Buy Before the Window Closes". Vector search ranks documents by embedding similarity, and in this naive design it can return loosely related ones.

**How many sources to expect.** The search stage caps the result count:

```python
"$vectorSearch": {
    "index": "vector_index",
    "queryVector": query_embedding,
    "path": "embedding",
    "numCandidates": 150,
    "limit": 5,
}
```

The sample run listed five articles, in line with `"limit": 5`, and the hydrogen article was the third of them.

**How to check what was retrieved.** Use the tutorial's display pattern, which prints the answer first and the sources under their own label:

```python
response, source_information = handle_user_query(query, collection)
print(f"Response: {response}")
print(f"\\nSource Information: \\n{source_information}")
```

Articles are printed one per line, each with Title, Company Name, Company URL, Date Published, Article URL and Description. Scanning titles and company names exposes a stray match quickly. The hydrogen entry, for instance, carried the company name Air Products & Chemicals and the date 2023-07-28.